**`SYSTEM_PROMPT_DYNAMIC_BOUNDARY` in the TypeScript Claude Agent SDK**

`SYSTEM_PROMPT_DYNAMIC_BOUNDARY` is a marker exported by `@anthropic-ai/claude-agent-sdk`. It lets a custom `systemPrompt` be written as an array of strings, with the marker placed between the static text and the text that changes per request, so the static text can stay in the prompt cache.

```typescript
systemPrompt: [instructions, SYSTEM_PROMPT_DYNAMIC_BOUNDARY, ticketContext]
```

Only the TypeScript SDK accepts this array form; the Python Agent SDK does not. Claude Code v2.1.334 or later is needed outside the Claude API and Claude Platform on AWS, or when pre-release capabilities are off.